# How to show useful context in a permission prompt (TypeScript Agent SDK)

A `canUseTool` callback replaces Claude Code's interactive permission prompt. The SDK calls it when permission evaluation resolves to asking, so your application decides what the approver sees. The third argument carries optional context worth displaying.

1. **State the reason.** `decisionReason` explains why the request was triggered.
2. **Name the file.** `blockedPath` is the path that caused the request, when a path is involved.
3. **Identify the caller.** `agentID` holds the sub-agent's ID if the call comes from inside a sub-agent.
4. **Identify the MCP server.** For tools named `mcp__*`, `mcpServer` supplies `name`, the server that serves the tool, and `source`, where its definition came from. Other tools do not have this option. It needs Agent SDK v0.3.274 or later.
5. **Flag unchecked auto mode requests.** `autoModeUnchecked` appears, with the value `true`, when Claude Code is asking your application in place of auto mode's safety check. Put such a request in front of a person. The option needs Agent SDK v0.3.339 or later and is related to `askWhenAutoModeCannotCheck`.

```typescript
const canUseTool: CanUseTool = async (toolName, input, options) => {
  const lines = [`Tool: ${toolName}`];
  if (options.decisionReason) lines.push(`Why: ${options.decisionReason}`);
  if (options.blockedPath) lines.push(`Path: ${options.blockedPath}`);
  if (options.agentID) lines.push(`Sub-agent: ${options.agentID}`);
  if (options.mcpServer) {
    lines.push(`Server: ${options.mcpServer.name} (${options.mcpServer.source})`);
  }
  if (options.autoModeUnchecked) lines.push("Not checked by auto mode");

  // confirmWithPerson is your application's own function
  return (await confirmWithPerson(lines, input))
    ? { behavior: "allow" }
    : { behavior: "deny", message: "Declined by user" };
};
```

Do not skip building the prompt because your tools have allow rules. An allow rule leaves out the actions that no permission mode auto-approves, and those are not pre-approved by it.